Running Claude Opus 5 at its two highest effort levels, `xhigh` and `max`, or changing effort per message during a conversation, is incompatible with turning thinking off. A Messages API request such as the following receives a 400 error:

```json
"model": "claude-opus-5",
"thinking": {"type": "disabled"},
"output_config": {"effort": "xhigh"}
```

Two corrections work. One is to delete the `thinking` field from the request, and the other is to replace its value so that it reads `thinking: {"type": "adaptive"}`.